`match event.type` is how a Python client of Claude Managed Agents (beta) routes session events to handlers. It runs inside `for event in stream:`, and `stream` comes from using `client.beta.sessions.events.stream(session.id)` as a context manager. Each `case` names an event type as a string, such as the events of dynamic workflow runs:

```python
with client.beta.sessions.events.stream(session.id) as stream:
    for event in stream:
        match event.type:
            case "workflow_run.created":
                print(event.workflow_run_id)
            case "session.status_terminated":
                break
```

The `break` leaves the `for` loop. To start work, send the `user.message` inside the `with` block, ahead of the loop.